Claude Code cloud sessions work well for tasks you want to queue up. A cloud session runs on cloud infrastructure with code from your GitHub repositories, so when you have a list of changes but don't want to work on them right now, you can start them in the cloud and look over the results later. This lets you batch similar work together, or delegate tasks during stretches when your focus is elsewhere.